**Questions and answers on Pursuit's coverage and tools**

*What does Pursuit monitor?*
Pursuit, a plugin for Claude built for public sector selling, puts its coverage at 170,000+ public sector entities. It says it follows them through council meetings, budget documents, strategic plans and FOIA (Freedom of Information Act) procurement data, in order to surface buying signals to go-to-market (GTM) teams.

*Does Pursuit stop at reporting signals?*
The company says it does not. Its Claude marketplace listing states: "And we don't just signal opportunities, we route them into your workflows so you’re constantly generating pipeline." Pipeline here means a seller's prospective deals.

*How many tools does the plugin list, and which ones look things up?*
The listing names 24 tools. For searching and querying there are `search-entities`, `search-contacts`, `search-documents`, `search-api` and `query-graphql`. The three retrieval tools are `get-document`, `get-entity-research` and `get-radar-profile`.

*Which tools concern products?*
Three of them do: `create-product`, `list-products` and `update-product`.

*Which filter tools are listed?*
The plugin has five. Persona filters are covered by `list-persona-filter` and `manage-persona-filter`, while authority-level filters are covered by `list-authority-level-filter` and `manage-authority-level-filter`. The fifth is `list-filter-options`.

*Is there a tool for inviting users?*
Yes, Pursuit's tool list includes `invite-user`.